**I keep hearing that risk teams at investment firms are building AI agents. Are these just chatbots that start from zero every time someone opens them?**

Not in the setup that Anthropic describes in its guide "The AI investment firm". The chapter on middle-office risk management says that risk teams are building agents that keep context from one day to the next. A typical agent works alongside the risk managers, uses the firm's own data, and helps them explain each day's changes in risk across asset classes. In the guide's daily commentary use case, that carried-over context means the agent can draw on prior days when it answers a risk manager's follow-up questions.